**Handling failures in a Ruby client for MCP**

Tool calls can go wrong and connections to a server can have problems, so a Ruby client for the Model Context Protocol (MCP) needs a plan for both. Connection issues should be dealt with gracefully, and errors should come with messages that mean something to the person reading them. For the tool calls themselves, the best practice given with the "Build an MCP client" Ruby tutorial is to enclose them in `begin`...`rescue` blocks.